`The packages it lists are not installed` and `were not installed, because ...` are notes that Claude Code attaches to a plugin whose dependency install left no `node_modules` directory. One of them appears on the affected plugin in the `/plugin` panel and in the output of `claude plugin list`. Neither note stops the plugin from loading, but the parts of it that need the missing packages may not work.